# How to Check Method Names in a Zoom Contact Center iOS Integration

These steps use the iOS reference map from the contact-center skill of the partner-built Zoom plugin, which is kept in Anthropic's knowledge-work-plugins repository. The map lists the key methods of the Zoom Contact Center iOS SDK, so it can serve as a checklist when reviewing an app's code.

**Step 1: Open the headers.** The SDK's header files, `ZoomCCInterface.h` among them, are packaged in the iOS SDK zip. The map treats them as a primary reference for the API, so keep them open during the review.

**Step 2: Compare the interface calls.** The map groups six key methods under the label "Interface":

```
sharedInstance
chatService
zvaService
videoService
scheduledCallbackService
getCampaigns
```

**Step 3: Compare the lifecycle calls.** Four more methods appear under the label "Service lifecycle":

```
initializeWithItem
login
logout
fetchUI
```

**Step 4: Search for the deprecated method.** Look through the app for `onService:error:detail:`. That form is deprecated, and the map directs developers to its replacement, which adds a `description:` part at the end:

```
onService:error:detail:               (deprecated)
onService:error:detail:description:   (use this instead)
```

The old name is also the opening portion of the new name, so check each match to see whether `description:` follows it.

**Step 5: Settle open questions in the primary references.** The map supplies method names without parameter types or return types. When the review needs those details, return to the headers from Step 1.